An in-house legal team that receives a vendor contract, an NDA or a SaaS subscription agreement needs it measured against its own playbook and handled by the right kind of review. Anthropic's claude-for-legal repository on GitHub covers this with a skill in its Commercial Counsel plugin, commercial-legal. That skill picks among nda-review, vendor-agreement-review and saas-msa-review and delivers one integrated memo. It is named `review`, and users run it as `/commercial-legal:review`.